**What's the agent busy with during `requires_action`? I've been watching my Managed Agents session for a while, hoping it sorts itself out.**

The session is waiting on you. In the Claude Managed Agents beta (`managed-agents-2026-04-01`), `requires_action` signals that the agent has not finished and that your client has to respond.

Two kinds of response apply, both sent by POST to `/v1/sessions/$SESSION_ID/events`:

- For a tool call paused with `"evaluated_permission": "ask"`, send `user.tool_confirmation` with the event's `id` as `tool_use_id` and a `result` of `allow` or `deny`. Choose `deny` when no one is supervising.
- For an allowed custom tool call, run the tool yourself and send `user.custom_tool_result` with `custom_tool_use_id` and the output in `content`.

A paused custom tool call that you approve needs both events.